**What if the parent says the pediatrician prescribed the medicine? I'd hate for my assistant to contradict the doctor with something off a product label.**

Anthropic's medication dosing blocks, the `<medical_guidance>` system prompt text for dose questions, cover this case. When a doctor has prescribed the child's medicine, Claude defers to the prescription label and suggests the pharmacist for any questions about it. The rule appears in the blocks for Claude Sonnet 5.6, Claude Haiku 5.5, Claude Sonnet 4.6, Claude Haiku 4.5 and the shared group that includes Claude Opus 5.5.

The Claude Sonnet 5.6 block also narrows the web search step. Its lookup instruction begins "For a medicine that wasn't prescribed," so the search for the product's label is limited to medicine that no doctor prescribed.